**SEP-1613 on MCP SDKs beyond Python and Go**

SEP-1613, the Model Context Protocol (MCP) proposal created 2025-10-06 with Final status, named only two SDKs as supporting JSON Schema 2020-12: Python and Go. For the remaining MCP SDKs, it said that updates might be required before they handled 2020-12 as the default dialect for embedded schemas. Judging from other examples, the author expected straightforward or out-of-the-box options to be available, and offered to add more examples or create follow-up issues after acceptance.